**Briefing: the Zoom plugin's Next.js reference for the Video SDK**

Anthropic's knowledge-work-plugins GitHub repository contains the Zoom plugin, a partner-built Claude plugin for planning, building and debugging Zoom integrations. Its video-sdk skill has a web reference titled "Framework Integrations", which gathers official quickstarts and code patterns for using the Zoom Video SDK with popular frameworks, Next.js among them.

*Starting code.* For Next.js, the reference names zoom/videosdk-nextjs-quickstart as the official repository. That repository is the one linked for the App Router. Projects built on the Pages Router are pointed to the same repository's `pages-router` branch.

*Layout.* An App Router project in the reference is divided between server and client. A server route generates the JWT (JSON Web Token) that the client presents as its session signature, and a separate page holds the video call component. The SDK credentials live in `.env.local`:

```
app/
├── api/
│   └── signature/
│       └── route.ts      # Server-side JWT generation
├── video/
│   └── page.tsx          # Video call component
├── layout.tsx
└── page.tsx

.env.local
├── ZOOM_SDK_KEY="your-key"
└── ZOOM_SDK_SECRET="your-secret"
```

*The critical warning.* One point is labeled CRITICAL: "The Video SDK uses WebAssembly and must run client-side only." A top-level import of `@zoom/videosdk` causes server-side rendering (SSR) issues in Next.js. Two remedies are shown, which are the `'use client'` directive and a dynamic import written as `dynamic(() => import('@zoom/videosdk'), { ssr: false })`.